An unreported rounding bug shipped in a bill-splitting app for roommates, and friends ended up a few cents apart. The developer would happily dismiss several false alarms to avoid a repeat, but the prompt for his Claude Sonnet 5 code reviewer never says which mistake is worse.

Anthropic's recommended code-review prompt for Claude Sonnet 5 states that preference to the model directly:

```text
Your goal here is coverage: it is better to surface a finding that later gets filtered out than to silently drop a real bug.
```

The sentence names the goal, coverage, and ranks the two possible errors, so an extra finding is treated as cheaper than a missed bug. In the full prompt it follows an instruction to report every issue, including uncertain and low-severity ones, without filtering for importance or confidence at this stage.